Three fields are enough to acknowledge or resolve an alert through PagerDuty's Events API v2, so `payload`, `images`, `links`, `client` and `client_url` can be left out. According to the claude-tag-plugins `pagerduty-api` skill, the required ones are `routing_key`, `event_action` and `dedup_key`, and the shortened body applies when `/v2/enqueue` receives an `event_action` of `acknowledge` or `resolve`.

```json
{
  "routing_key": "<32-hex-char integration key>",
  "event_action": "acknowledge",
  "dedup_key": "..."
}
```